A plan, table or draft is easier to work with when it can be seen, copied and edited, so a person who wants that kind of reply while speaking to Claude should pick dictation over voice mode's spoken conversation. The same goes for anyone who wants to check a prompt first, since dictated speech lands in the message box as editable text before it is sent. Long, untidy requests also suit dictation: saying them is quicker than typing them, and Claude can follow even rough phrasing.